**No display size, tool name or zoom flag on the toolset**

With Claude's computer use toolset, you never state the screen's dimensions: coordinates follow the pixels of whatever screenshots you send back. You don't name the tool either, because member names are fixed by the version, and you control zoom as a member tool under `configs`. The parameters that did these jobs in earlier tool versions are rejected outright. A `computer_toolset_20260801` entry containing `display_width_px`, `display_height_px`, `display_number`, `name` or `enable_zoom` produces an `invalid_request_error`, so remove them when migrating.